**We're considering turning off Offline access for our Claude sign-in app. What would break, and could we undo it?**

Two things can fail once **Offline access** is off on the app's **Permissions** tab. Refreshes can start returning `invalid_client`. Code exchanges return `unauthorized_client` when the person had already approved a request containing `offline_access` before the setting changed.

Turning **Offline access** back on repairs both, within limits. Refresh tokens that were still valid work again. A refused authorization code isn't used up, so your app can resend it, provided that it hasn't expired. Note that `invalid_client` also appears for a failed client assertion, so the toggle isn't its only cause. Signing in with Claude is a Beta Service, and this behavior can change.